Priya is planning a meeting-notes app that runs inside Zoom and cannot decide how users should sign in. Some will install it for the first time, some will come back later, and her company already logs people in through Google.

The Zoom Apps SDK OAuth reference in the Zoom plugin, a partner-built plugin in Anthropic's knowledge-work-plugins GitHub repository, describes three OAuth flows that map onto those cases. The web-based redirect opens a browser and redirects back, and it is used for the initial install from the Marketplace. In-Client OAuth shows a popup inside Zoom with no redirect, and the reference assigns it to subsequent authorizations and labels it the best UX. Third-party OAuth goes through an external provider such as Auth0 or Google and applies when the app needs non-Zoom auth, which covers Priya's Google login.